# When trying again is the right fix in Claude Desktop SSH sessions

A Claude Desktop SSH session depends on a connection from your computer and on a Claude Code process on the remote machine. Either can stop, and several of the resulting messages call for a second attempt as the first step. The form of that attempt differs by message.

During setup, after the SSH login has succeeded, a failure message may include a code in square brackets. For `[CLI_UNRESPONSIVE]`, the remedy is a short delay: wait a minute and then try again.

Inside a session, the card `Session was interrupted` reports that the session stopped. One cause is that the Claude Code process on the remote machine ended. Selecting **Try again** or sending `continue` is the normal response, unless the card asks you to send your message again.

Sleep or a network loss can produce `Can’t reach <host>, and automatic retries have stopped.` Here the button is **Retry**. If it fails, run `ssh` to the same host in a terminal to see whether the failure also happens outside Desktop. On Windows, use PowerShell for that test, because Desktop doesn't use the `ssh` in Git Bash or WSL.

Time spent disconnected can also halt the task itself. Claude may be waiting for your approval or your answer to a question. Alternatively, Claude Code's sign-in on the remote machine may have expired, which leaves the task waiting until Desktop reconnects or ends it with `Claude Code on <host> stopped when its sign-in ended`. To continue a task that stopped while you were away, open its session, then either select **Try again** or send a message in the task's conversation.